**Q: A handful of our Claude API contract-summary tasks take far longer than the others. Deadline-and-stop, or send a backup request?**

Find out why those tasks are slow first, since the cause picks the lever. If they are slow because they do long work, limits and signals fit, with the cost that a stop which fires loses you that answer. If they are slow through variance, hedged requests fit: a second attempt goes out once a task reaches a deadline, and you pay for that second attempt on each task that gets there. Stalls are a third possible cause with different levers, namely retry settings, rate-limit headroom and compaction moved off the user's path. Your timing logs are the cheapest place to start diagnosing.